**Researcher and Copilot Studio compared: where Claude appeared in Microsoft 365 Copilot**

When Claude became available in Microsoft 365 Copilot on September 24, 2025, it started in two Microsoft products, the Researcher agent and Copilot Studio. Enterprise customers could pick Claude Sonnet 4 and Claude Opus 4.1 next to the model options that already existed, which Anthropic said gave organizations more flexibility to match an AI to their specific business needs.

| | Researcher | Copilot Studio |
|---|---|---|
| What it is | Microsoft's reasoning agent | A tool for creating and customizing enterprise-grade agents |
| Claude models named at launch | Claude Opus 4.1 | Claude Sonnet 4 and Claude Opus 4.1 |
| Kind of work | Complex, multistep research | Deep reasoning, workflow automation and flexible agentic tasks |

Researcher is an agent that Microsoft provides. It reasons over the web and trusted third-party data, and also over the user's own work content, including emails, chats, meetings and files. Users who had opted in could select Claude Opus 4.1 as their preferred model to power it.

Copilot Studio serves people who make agents themselves. From launch day they could build, orchestrate and manage agents powered by Anthropic models. Its multiagent systems and prompt tools let a builder choose Claude for specialized tasks as the builder sees fit.